Anthropic's Founder's Playbook adds a second step to its workflow integration audit, the review of a startup's top ten customers that records their automations, integrations, team workflows and estimated switching costs. Once the audit exists, the founder asks Claude to identify patterns across the group. Two questions guide that analysis: what types of integration create the deepest lock-in for this specific product, and what the startup could build or enable to deepen integration for customers who are currently at the surface.